Who should be asked to bid on a new coating job? A buyer who joined the plant last month doesn't yet know the supply base and needs a starting list.

In the Claude for Manufacturing plugin, step 8 of the `supplier-quote-request` skill builds a candidate list from three places:

1. The `### Approved suppliers` table in `## Plant context`. The plugin's `onboarding` skill captures it, with the columns Commodity | Approved | Notes.
2. ERP vendor records, from NetSuite, Infor M3 or the vendor export. These supply names, contacts and any vendor whose category fits the commodity.
3. The incumbent, meaning the supplier on the current purchase orders, which is included for comparison.

Each place answers a different question for the new buyer: who the plant has approved, who exists in the system and how to reach them, and who does the work today.